A startup founder selling handmade ceramics has an idea: keep the main assistant on one cloud and point the model that handles memory at another provider where she has credits. Anthropic's commerce-agents repository does not split models that way. All three model fields, `model`, `memory_model`, and `analysis_model` (the last one in the merchant config), go through the same client. That client targets one platform, so all three models must exist there. Before choosing GCP Vertex AI, AWS Bedrock, Microsoft Foundry, or an in-house gateway, she checks that the platform offers the model she plans to put in each of the three fields, not only the main one, and writes each id in that platform's format.